Before a math-proof siege run finalizes its proof, the draft can be put through a line of questioning with three outputs. First comes a ruling on each inequality, interchange, cited result and "it follows that": does it hold as written? Next, all errors and gaps are listed, ranked by severity. Last, the checker says outright whether the main claim is proved. These requests make up `DIR/r3_verify.md`, the verify query in the run directory of `/math-proof:siege`, a skill in the math-proof plugin for Claude Code.